A florist's order system is written in C#, and its developer wants Claude to suggest bouquets for each occasion. She has sketched her own HTTP wrapper and request classes because she doesn't know which library to pull in.

Anthropic's official C# SDK for the Claude API is the package named `Anthropic`. One command adds it to the project:

```bash
dotnet add package Anthropic
```

The `Anthropic` namespace contains `AnthropicClient`, the object through which requests are sent, so a single `using` line brings it into scope:

```csharp
using Anthropic;

AnthropicClient client = new();
```

Built this way, the client resolves credentials from the environment: `ANTHROPIC_API_KEY`, `ANTHROPIC_AUTH_TOKEN` or an `ant auth login` profile. For a fresh project, the order is `dotnet new console`, then `dotnet add package Anthropic`, then editing `Program.cs`, then `dotnet run`. Request types such as `MessageCreateParams` come from `Anthropic.Models.Messages`.